An accounting consultant supports a client whose books are in Arfiti. The client wants its own tool for one country's wage calculations, and the consultant wonders whether it would need a separate link to the company's data.

The Arfiti plugin for Claude includes a command for designing such a tool:

```
/author-country-plugin
```

With it, a user designs their own country plugin. The listing names two kinds: a payroll calculator or a VAT declaration. The result works with the user's Arfiti company through the same connector, which in this plugin is named Arfiti and connects to mcp.arfiti.com. For the consultant, the wage tool is the payroll calculator option, and it would reach the client's company over that existing connector. A later request for a VAT filing tool would start from the same command.